`@tool`, a decorator imported from `langchain.agents` (langchain 0.1.11, Python), turns a function into a tool that an agent can use. The Claude Cookbook tutorial "Claude RAG agents with LangChain v1" of March 14, 2024 applies it to `arxiv_search`, whose docstring states when to use it, and lists the result in `tools`. Inside, `embed` is a `VoyageEmbeddings` object and `index` a Pinecone index.

```python
from langchain.agents import tool

@tool
def arxiv_search(query: str) -> str:
    """Use this tool when answering questions about AI, machine learning, data
    science, or other technical questions that may be answered using arXiv
    papers.
    """
    xq = embed.embed_query(query)
    out = index.query(vector=xq, top_k=5, include_metadata=True)
    results_str = "\n\n".join([x["metadata"]["text"] for x in out["matches"]])
    return results_str

tools = [arxiv_search]
```